**How `skills` affects `setting_sources` (Claude Agent SDK for Python)**

`setting_sources`, the `ClaudeAgentOptions` field that picks which filesystem settings load, behaves differently once `skills` is set. Left at `None` without `skills`, it loads all sources. Left at `None` with `skills` set, it loads only the user and project sources, and local settings are skipped. Keeping local settings in that case takes an explicit `setting_sources` value.

```python
from claude_agent_sdk import ClaudeAgentOptions

# setting_sources unset: user and project settings load, local settings don't
options = ClaudeAgentOptions(skills="all")
```